No `POST` or `DELETE` request exists for custom roles in the Claude Admin API, so a Claude Enterprise (claude.ai) administrator manages them in claude.ai organization settings. Code can still list the roles, fetch one by ID and see what it grants. Those three reads map to `/v1/organizations/rbac_roles`, `/v1/organizations/rbac_roles/{rbac_role_id}` and `/v1/organizations/rbac_roles/{rbac_role_id}/permissions`. They accept the `read:members` scope and are closed to Claude Console (Claude Platform) organizations.